The project-artifact plugin, from Anthropic's `claude-plugins-official` repository, builds its project status page as one self-contained HTML file organized into tabs. The page carries an overview with success criteria, the sequence of workstreams, and a "Next steps" strip that is always visible. Tabs for background, plan, risks and FAQ are conditional: they appear only when they earn their place.